**Getting back a collapsed paste that vanished from the prompt**

You press `Ctrl+W` or `Ctrl+K` in Claude Code, or run a vim delete such as `df]` that uses an `f`/`t` motion, and an entire collapsed paste disappears even though the deleted range only reached inside its `[Pasted text #N]` placeholder. Claude Code removes the placeholder as one unit in that situation. Recovery depends on how the deletion was made. After the vim delete, the key is `p` in NORMAL mode; after the word or line shortcut, it is `Ctrl+Y`.